# How to print readable labels for boolean Compliance API setting updates in Python

The Compliance API feed at `GET /v1/compliance/activities` reports changes to a Claude organization's settings in `ClaudeOrganizationSettingsUpdated` activities. These steps turn the entries of an activity's `updates` array into readable lines.

**Step 1: learn what each `type` governs.** `ask_your_org_enabled` belongs to "Ask your org", the setting that lets members search across the organization's connected sources. `claude_for_apple_watch_enabled` records Claude for Apple Watch being turned on or off for the organization. Whiteboards and Sheets, both built-in Artifact types from Anthropic, each have an entry for the setting that lets members create them. Files moving to connectors and files coming from connectors are likewise tracked separately. `skills_over_mcp_enabled` belongs to Skills over MCP, which lets members use skills that connectors serve. Two more entries cover installing artifacts as apps in Claude Desktop and letting those installed apps ask members for desktop features such as notifications and keyboard shortcuts.

**Step 2: build a lookup table.**

```python
LABELS = {
    "ask_your_org_enabled": "Ask your org search",
    "claude_for_apple_watch_enabled": "Claude for Apple Watch",
    "artifact_type_whiteboard_enabled": "Create Whiteboards",
    "artifact_type_sheets_enabled": "Create Sheets",
    "connector_file_uploads_enabled": "Send files to connectors",
    "connector_file_downloads_enabled": "Get files from connectors",
    "skills_over_mcp_enabled": "Skills over MCP",
    "artifact_install_as_app_enabled": "Install artifacts as apps in Claude Desktop",
    "artifact_app_permissions_enabled": "Artifact apps may ask for desktop features",
}
```

**Step 3: print both values as received.** These nine types hold booleans, but `previous_value` and `current_value` are optional and nullable, so read them with `.get()` and leave null unconverted.

```python
def print_changes(activity):
    for update in activity["updates"]:
        label = LABELS.get(update.get("type"))
        if label:
            print(label, update.get("previous_value"), "->", update.get("current_value"))
```

Entries with any other `type` are skipped, and the `updates` array can hold many more types than these nine.